Imagine a Claude Tag domain entry with three path patterns, one of which an administrator rewords. The entry still has three patterns afterward, so placing its `ccr_agent_proxy_rule_updated` event beside the previous Activity Feed event reveals nothing about the new wording. Rule events contain no pattern text and give only a tally, in the field `path_pattern_count`. Reading the domain entry shows how the patterns read now. The Claude Tag API is in beta, with availability limited to Claude Enterprise organizations.